Staging fails and production passes, yet both copies of a beekeeping advice app send the same request body, including `"thinking": {"type": "enabled", "budget_tokens": 10000}`. The one difference is the model: production calls Claude Sonnet 4.6, and staging is trying out Claude Opus 5.6.

That request uses extended thinking, the Claude API mode with a fixed reasoning budget, and models treat it differently. Claude Opus 4.6 and Claude Sonnet 4.6 still serve it, although the mode is deprecated on both. Claude 4.7 and later models, Claude Opus 5.6 among them, answer `"enabled"` with a 400 error.

Both environments should move to adaptive thinking, production included. The developer deletes `budget_tokens`, changes `thinking.type` to `"adaptive"`, and sets the depth through `output_config.effort`, for example `output_config={"effort": "high"}` in the Python SDK.